**Building a retry queue for Claude batch failures. Which exact field decides whether an item gets requeued automatically?**

Use `result.result.error.error.type`, with `error` appearing twice in the path. For an `"errored"` result from the Claude Message Batches API, a type of `"invalid_request_error"` means the request failed validation, so it has to be fixed before any retry and should stay out of the automatic queue. Handle every other type as a server error, which is safe to retry. In TypeScript, where `result` is one item from `client.messages.batches.results()`:

```typescript
if (result.result.type === "errored") {
  const apiError = result.result.error.error;
  if (apiError.type === "invalid_request_error") {
    console.log(`[${result.custom_id}] Validation error - fix and retry`);
  } else {
    console.log(`[${result.custom_id}] Server error - safe to retry`);
  }
}
```